Tomás, a freelance game developer, writes long task descriptions when he hands work to agents in Claude Code, and he wants to split them over several lines the same way he does at the ordinary prompt. Claude Code 2.1.248 changed the keys in the agent view dispatch input, the field where he types a task to send off, so that this works.

Pressing shift+enter there now inserts a newline, which matches how the prompt behaves. Pressing ctrl+enter now dispatches the task and attaches to it. Tomás therefore types the first line of his description, presses shift+enter to continue on a new line as often as he needs, and finishes with ctrl+enter when he wants to send the task and attach in one step.